**Which roadmap items should send us back to reclassify a Claude offering as promptable or non-promptable?**

*Product wants file uploads and a "refine this result" box next quarter.*

Both of those do. Classify the offering again before you make any of these changes:

- Adding a chat box, a custom instructions field, or an API
- Showing Claude's output where you previously showed only your own data
- Letting people edit or extend a result by prompting
- Accepting a new kind of content, such as links or file uploads

An offering is promptable when customers give open-ended instructions and get open-ended output, and non-promptable when your product limits either. The classification sets whom you can serve with Enterprise Frontier Safeguards (EFS) or, on certain models, zero data retention (ZDR).